`Connection test passed, but a second test could not run.` can appear when you test the connection between Claude Code and a GitHub Enterprise Server (GHES) instance on a Team or Enterprise plan. It says that the first test succeeded, while the second one, which connects the way Anthropic-hosted cloud sessions do, didn't run. Try again in a few minutes. A differently worded message, saying that the second test failed, is the one whose fix involves firewall rules.